**Plugins vanished after a repository move**

Following a merger, Ingrid moved her company's plugin repository to a new GitHub organization and edited the address on a test machine. Every plugin installed from it disappeared.

Claude Desktop on 3P, the third-party deployment, treats a change to an `allowedPluginMarketplaces` entry's `url`, `repo` or `path` as removing the marketplace, which uninstalls the plugins that users installed from it. Changing `ref` does not count as a removal.

To avoid this, she sets the new entry's `expectedName` to the old marketplace's manifest name, in the same change that removes the old entry. The letter case must match, and the field must be left set afterward.

```json
{
  "source": "github",
  "repo": "example-merged-co/plugins",
  "expectedName": "Acme-Plugins"
}
```

Plugins that the new marketplace holds under the same names then normally stay installed, though some exceptions exist.